**Quick-reference card: starting Claude Managed Agents sessions from Go**

Keep this card beside code that calls `client.Beta.Sessions.New` in the Anthropic Go SDK. An agent is the stored object holding `Model`, `System` and `Tools`; a session refers to an existing agent through its `Agent` parameter, whose type is `anthropic.BetaSessionNewParamsAgentUnion`.

**Before the call: where credentials come from**

`anthropic.NewClient()` with no options accepts any of these:

| Source | Kind |
|---|---|
| `ANTHROPIC_API_KEY` | environment variable |
| `ANTHROPIC_AUTH_TOKEN` | environment variable |
| `ant auth login` | profile created by the Anthropic CLI |

**In the call: how to name the agent**

| Situation | What to use |
|---|---|
| No particular agent version is needed | `OfString` with the agent ID |
| A specific version is needed, SDK newer than 2.16.0 | `OfBetaManagedAgentsAgent` |
| A specific version is needed, SDK 2.16.0 or older | `OfBetaManagedAgentsAgents` |
| This session needs another model, system prompt or tools | the `agent_with_overrides` form of `agent` |

The first row in code:

```go
Agent: anthropic.BetaSessionNewParamsAgentUnion{
    OfString: anthropic.String(agent.ID),
},
```

**Notes**
- The two versioned rows describe the same field under two names. Only the final `s` differs, so confirm the SDK release before typing it.
- An override made with `agent_with_overrides` lasts for that one session. It is a per-session departure from the configuration set on the agent object.
- Every row assumes an agent that already exists.